`interest_rate_curve` is the LSEG tool that the `/analyze-bond-rv` command, part of the LSEG Financial Analytics Plugin, uses to obtain the risk-free yield curve. The command has Claude call it in two stages, list and then calculate, for the currency of the bond under analysis. Claude then interpolates the curve at the bond's maturity to compute the G-spread, the bond's spread measured against that risk-free curve.